Hannah, a data engineer at a furniture retailer, has been asked to load her Anthropic organization's activity figures into the company warehouse. Before designing tables, she needs to know which kinds of activity her Rust loader can fetch and what shape the calls take.

The Anthropic Rust SDK groups this data under `client.organization().analytics()`, which has seven sub-resources:

- `summaries()`
- `users()`
- `apps().chat().projects()`
- `connectors()`
- `plugins()`
- `skills()`
- `artifacts()`

All seven follow one pattern. Each offers only a `list` method, which sends a `GET` to a path under `/v1/organizations/analytics/` and returns a `Page` of records when awaited. None has a `retrieve`, `create`, `update` or `delete` method. The parameter type and the record type differ per sub-resource: `users().list` takes `UserListParams` and returns `Page<AnalyticsUserActivity>`, for example. Hannah can plan seven read-only loaders with the same structure.